**Privilege options in a hardened Docker container for an agent**

Four `docker run` options limit privileges for Claude Code or an Agent SDK application:

```bash
docker run \
  --cap-drop ALL \
  --security-opt no-new-privileges \
  --security-opt seccomp=/path/to/seccomp-profile.json \
  --user 1000:1000 \
  agent-image
```

`--cap-drop ALL` removes Linux capabilities such as `NET_ADMIN` and `SYS_ADMIN` that could enable privilege escalation. `--security-opt no-new-privileges` keeps processes from gaining privileges through setuid binaries. `--security-opt seccomp=...` restricts the available syscalls; Docker's default blocks about 44, and a custom profile can block more. `--user 1000:1000` runs the container as a non-root user.